A further assurances clause, as the `ip-clause-review` skill describes it, is the counterparty's agreement to sign whatever else is needed to perfect an IP assignment later. The skill, which belongs to the `ip-legal` plugin in Anthropic's claude-for-legal repository, lists this clause as one of the five items in its assignment gap check, and its severity table gives missing further assurances as an example of 🟠 High.